Anthropic's webinar page for "How Anthropic secures its agents," a session scheduled for January 20, 2027, opens by naming the risks that come with giving an AI agent real access. In its words, "Giving an agent real access means planning for three things: overreach, hijacking and misuse." The page adds that human approval alone won't catch all three.